Console management of Claude for Microsoft 365 works through member sign-in. A member signs in from the add-in with their Claude account, and the add-in then receives its connection and its settings from the Enterprise Admin Console. Prompts continue to go to the organization's gateway or cloud provider. Two limits apply: the settings reach only members who sign in to this organization, and members are able to change the connection. For that reason, access has to be controlled at the gateway or provider.